**`role: "system"` messages in the `messages` array**

`role: "system"` is a third message role that the Claude API's beta Messages endpoint accepts in `messages`, next to `user` and `assistant`. The `content` of a system message is optional. When present, it is either a plain string or an array whose entries are text blocks, tool addition blocks (`BetaRequestToolAdditionBlock`) or tool removal blocks (`BetaRequestToolRemovalBlock`).

```json
[
  {"role": "user", "content": "Can you explain LLMs?"},
  {"role": "system", "content": "Answer in plain English."}
]
```